After a link is verified, a Google Cloud project owner may want to withdraw Anthropic's read-only access to the project's basic details and IAM policy. That is allowed whenever you choose, for any linked cloud account, and the link stays in place. For Google Cloud projects and AWS accounts, refreshing the linked account stops being possible until the access is granted again. To find the steps, open the account's page in Anthropic's Verification Portal and look under **How to revoke**.